**I put our subsidiary's name, `acme-europe`, in `organization_id` and the plugins endpoint came back with `400`. I thought names were fine there?**

Names aren't accepted. The `organization_id` query parameter of the Claude Enterprise Plugins API takes exactly two forms: the organization UUID shown in claude.ai's settings, or the `org_`-prefixed form of that ID. A value that is neither a UUID nor an `org_` ID returns `400`, which is what happened with `acme-europe`.

Copy the UUID from the settings and send that on your `GET` request. A correctly formed ID can still fail, though with `404`, for example when the organization isn't under your key's parent organization or the API isn't available to it.